A deployment bot built on Claude Managed Agents needs a token for a hosting provider on every run. Since the bot already keeps notes between runs, the developer thinks of saving the token in one of those notes.

The notes sit in a memory store (public beta), a collection of text documents that persists across sessions, and credentials, API keys and tokens must never be stored there. Memories are returned verbatim into future contexts. A key written once is therefore replayed into every later session that mounts the store, whatever task that session is doing.

Secrets belong in a vault as `environment_variable` credentials. The developer stores the hosting token that way and keeps the memory store for text such as deployment conventions and lessons from earlier runs.